# Briefing: Examples and Scripts in the agent-development Skill

The plugin-dev toolkit in the GitHub repository anthropics/claude-plugins-official provides seven skills for building Claude Code plugins. One of them, agent-development, covers agents, which are autonomous subprocesses that carry out complex, multi-step tasks independently. Besides its core guidance, the skill names four working files, split between two directories.

**Example files, in `examples/`**

- `agent-creation-prompt.md` is a template for AI-assisted agent generation, the method in which a prompt produces an agent configuration that is then converted to the agent file format.
- `complete-agent-examples.md` contains full agent examples for different use cases.

**Utility scripts, in `scripts/`**

- `validate-agent.sh` validates the structure of an agent file.
- `test-agent-trigger.sh` tests whether an agent triggers correctly.

The two directories serve different moments. The files in `examples/` show how to generate an agent and what finished agents look like. The development tools in `scripts/` check an agent file that already exists, and each answers a separate question: one concerns the file's structure, and the other concerns triggering.

The skill's advice on where to put the effort is given in one sentence: "Focus on clear triggering conditions and comprehensive system prompts for autonomous operation." Triggering conditions are the circumstances, written in the agent's `description` field, under which Claude should trigger the agent. The system prompt is the text that defines how the agent behaves. Of the two scripts, `test-agent-trigger.sh` is the one that addresses the first of those priorities.